Will an automated model upgrade strip the `anthropic.` prefix from Amazon Bedrock model IDs? It will not, since platform-specific ID formats are kept intact. The upgrade also leaves out edits tied to features that partner-operated platforms lack. Both safeguards come from cloud platform detection, one of the steps that the `claude-api` Agent Skill performs when `/claude-api migrate` moves code to a newer Claude model.